Henrik, a freelance developer, is handing a finished web shop over to a client whose in-house team has its own way of working. He needs to strip his specification-checking setup out of the repository, but the client has paid for the specification and must receive it intact.

The setup came from SpecSheriff, a Claude marketplace plugin that holds a specification, its tests and its code to one another. Its spec-remove skill takes SpecSheriff out of a repository and is described as the reverse of spec-init, the skill that sets a repository up. Three things are removed: SpecSheriff's git hooks, the plugin declared for every clone, and its settings. The specification is left as it is. Henrik can therefore use spec-remove before the handover, and the client gets a repository without those three pieces and with the specification unchanged.